**Version 0.75.0 of the Anthropic Python SDK**

Version 0.75.0 of the Anthropic Python SDK was released on 2025-11-24. It added API support for Effort, advanced tool use features, Autocompaction, and Computer Use v5. The same release also added support for the Claude Opus 4.5 model. All of these arrived together, so a Python project that moved from 0.74.0 to 0.75.0 gained the four features and the model in one upgrade.